**Migration note: taking a PDF feature from the Claude API to another platform (Python SDK)**

Suppose this call already runs on the first-party Claude API:

```python
client = anthropic.Anthropic()
message = client.messages.create(
    model="claude-opus-5-6",
    max_tokens=1024,
    messages=[{
        "role": "user",
        "content": [
            {"type": "document", "source": {
                "type": "url",
                "url": "https://assets.anthropic.com/m/1cd9d098ac3e6467/original/Claude-3-Model-Card-October-Addendum.pdf",
            }},
            {"type": "text", "text": "What are the key findings in this document?"},
        ],
    }],
)
```

The PDF travels in a `document` content block, whose `source` here is a URL. The Messages API has two other kinds: base64-encoded data, and a `file_id` from an upload to the Files API. The platform decides which kinds are open to you, so check the destination before moving the code.

| Destination | PDF support | Restriction on sources |
| --- | --- | --- |
| Claude Platform on AWS | Stable | None noted |
| Claude Models on Google Cloud (Anthropic managed) | Stable | None noted |
| Amazon Bedrock | Stable | Base64 only |
| Amazon Bedrock (bedrock-runtime) | Stable | Base64 only |
| Claude Models on Google Cloud (Google managed) | Stable | Base64 only |
| Microsoft Foundry | Stable | `file_id` needs a Hosted on Anthropic deployment |

On the three base64-only destinations, the URL block above has to be replaced by one that carries the encoded file. On Microsoft Foundry, confirm the deployment type before relying on `file_id`.

Recheck request size too. The 128 MB maximum belongs to the first-party Claude API, and the figure varies by platform. A request may hold up to 600 pages, or 100 when its context window is under 1M tokens. Both limits count the whole payload, including content sent beside the PDF.